Finding out what a cryptocurrency traded at on one particular day in the past is a single-date lookup, while seeing how its price moved across a period calls for a chart. Claude can do either, with the chart spanning any date range, through a connector from the claude.com marketplace. The listing that describes these historical features belongs to the CoinGecko connector.